**My understanding is that LegalZoom's Claude connector stops at AI review, and if I need a real lawyer I have to go find one myself. Correct?**

No. The Claude marketplace listing for the LegalZoom connector says that when a matter requires professional expertise, users "will be routed directly into LegalZoom's network of vetted attorneys." The listing describes the guidance from those attorneys as timely and jurisdiction-specific, meaning it is tied to the law of the relevant place. The handoff has a condition: it applies when the matter needs professional expertise. As for scope, the listing gives a range running from contract questions to small business matters.